**Telegram plugin for Claude Code**

The Telegram plugin, identified as `telegram@claude-plugins-official`, is one of Anthropic's channel plugins and lives in the anthropics/claude-plugins-official repository on GitHub. It connects a Telegram bot to Claude Code by means of an MCP server. That server logs into Telegram as a bot, and whenever the user messages the bot, it forwards the message to the user's Claude Code session. It also provides Claude with tools to reply to messages, react to them, or edit messages.